A logistics tool lets an agent request shipping quotes that the company's backend supplies. The backend answers only after being notified that the agent has gone quiet, and some quote requests sit unanswered while the job still appears busy.

The setup uses async tools in Claude Managed Agents (beta) and depends on the `session.status_idled` webhook, which signals that an agent is awaiting input. With async tools, a call can wait for your answer while the session stays `running`. As a result, `session.status_idled` might not fire for that call, and a backend that waits for the webhook can miss the request.

The fix is to answer tool calls as they arrive on the session's event stream. The backend listens to the stream, fetches the quote when the call appears, and replies. The webhook still serves for cases like waiting on a new user message.